**Q: I'm a first-year grad student and I tend to ramble when explaining my project. How does the Bio-Research plugin's scientific-problem-selection skill suggest ordering the story?**

Phase 2 of Skill 8 (Integration and Synthesis) lays out a five-part narrative arc. Setting comes first: what is known, the gap or opportunity, and why it matters. Problem Statement is second. Your Approach follows, including what is novel and how your optimization function (from the Skill 3 impact assessment) shapes the approach. Strategy covers fixed vs. floating parameters, decision points, risk mitigation and adversity contingencies. The arc ends with Why You, which names your competitive advantage, lab expertise, passion and alignment, and timeline and resources.